Tunnel credentials in a Claude Enterprise MCP (Model Context Protocol) tunnel comprise the connect token, the setup token, the certificate authority (CA) and the proxy's server certificate. The `setup` component renews the server certificate during its scheduled runs. Operators are still advised to plan for expiry by tracking the dates on which the tunnel's tokens and certificates run out.